**I assumed I need Ctrl+Enter to submit a comment on a Claude Slides deck. Is plain Enter enough?**

Either one posts it. On a Claude Slides deck or a Claude Design design, a new comment or a reply goes out with Enter or Ctrl+Enter on Windows, and with Return or Cmd+Return on Mac. After you post a new comment, it opens and focus moves to its reply field, so anything you type next becomes a reply to that comment. The modifier is required in one case only: saving an edit to a comment that's already posted takes Ctrl+Enter (Cmd+Return on Mac), and the plain key won't save it.